**`user_config` in an MCPB bundle**

`user_config` is a block in the manifest of an MCPB bundle, the packaged MCP server format that a Claude Code plugin can include. It declares the settings that the server needs from the user. When one of those settings is required and has no saved value, the bundled server doesn't start. Claude Code reports this on the **Errors** tab of `/plugin`:

```text
Bundled MCP server "<name>" was not started: it needs configuration
```